A capacity planner at a ticketing company watches support queues sit quiet for days and then flood within minutes, and he wonders how another business with spiky demand framed its requirements. Coinbase, the cryptocurrency exchange, faced unpredictable spikes in trading volume and customer inquiries. Anthropic's case study on Coinbase's use of Claude says the company needed a flexible AI solution to automate routine inquiries, assist human agents, improve help center functionality, scale rapidly to handle demand surges, and maintain strict security and compliance standards. Varsha Mahadevan, Senior Engineering Manager at Coinbase, explained the reason: "Traffic patterns are volatile, with sudden and intense spikes in activity. This demanded a solution that prioritized high availability to handle these surges seamlessly."